**Seeing the changes before a practice profile is replaced**

A lawyer who says "my playbook changed" or "let's redo the interview" is making an explicit request to repeat setup, and is meant to see a diff before the current practice profile gets overwritten. The practice profile is the plain-text record of the team's playbook positions and escalation matrix. This repeat-then-diff sequence is an instruction to Claude in the cold-start-interview skill of the commercial-legal plugin, published in Anthropic's claude-for-legal GitHub repository.